**The three files behind a new investigation in the employment-legal plugin**

The employment-legal plugin in Anthropic's claude-for-legal GitHub repository contains a reference skill called internal-investigation. Users do not invoke it directly; commands such as `/employment-legal:investigation-open` load it. In Mode 1 (opening a new matter), Step 2 instructs Claude to create `log.yaml`, `sources-checklist.yaml` and `documents-reviewed.yaml` in `~/.claude/plugins/config/claude-for-legal/employment-legal/investigation-[matter-slug]/`, where the slug is the matter's identifier in the folder name.

The log is the central record:

```yaml
# [WORK-PRODUCT HEADER — per plugin config ## Outputs — differs by role; see `## Who's using this`]
matter: "[matter name]"
matter_slug: "[slug]"
opened: "[ISO date]"
attorney_directed: [true/false]
allegation: "[plain-language summary]"
complainant: "[name/role or anonymous]"
respondent: "[name/role]"
conduct_timeframe: "[approximate dates]"
investigation_type: "[HR/financial/executive/whistleblower/other]"
status: open
last_updated: "[ISO date]"

issues:
  - "[Issue 1 — derived from allegation, e.g. 'alleged hostile work environment']"
  - "[Issue 2 if applicable]"

entries: []

evidentiary_gaps: []
```

Its first line is the work-product header, a marking taken from the plugin configuration that differs by the user's role. The skill warns that the marking does not itself create privilege. The fields below it describe the matter, and the complainant may be recorded as anonymous. The `issues` list is derived from the allegation, while `entries` and `evidentiary_gaps` begin empty.

Document review has its own file. The `documents-reviewed.yaml` template opens with the same header, names the matter, and keeps two counters, `total_reviewed` and `total_surfaced`, each set to 0 at creation. It also records a `last_updated` date and holds a `documents` list with nothing in it yet.

The remaining file, `sources-checklist.yaml`, is generated from a template chosen by investigation type.